`src_endpoint.ip` and `http_request.user_agent` sit outside the `actor` object, yet they are filled from `actor.ip_address` and `actor.user_agent` when an Anthropic Compliance API Security posture activity is mapped to Open Cybersecurity Schema Framework (OCSF) 1.6.0. `actor.user_id` and `actor.email_address` stay inside it. All four apply to a `user_actor` only. `metadata.profiles` lists `host`, the optional attribute set that carries `actor`.

```json
{
  "metadata": { "profiles": ["host"] },
  "actor": {
    "user": {
      "uid": "user_01TuVwXyZaBcDeFgH2JkLmN4",
      "email_addr": "admin@example.com"
    }
  },
  "src_endpoint": { "ip": "192.0.2.34" },
  "http_request": { "user_agent": "ExampleBrowser/1.0" }
}
```